The volunteer treasurer of a small online community keeps a list of recurring questions: how much the shared wallet holds, whether last week's payment went through, what the group has staked, and which proposals are up on the network. She would like one tool that lets Claude answer all of them.

The BlockchainQuery plugin from the Claude marketplace covers that range. It lets Claude query eight kinds of blockchain data: balances, transactions, blocks, smart contracts, token metadata, staking positions, governance proposals and domain resolution. Her wallet question is a balance query, the payment is a transaction query, the staked funds are a staking position, and the votes fall under governance proposals. After she adds BlockchainQuery to Claude, these lookups run live through Pocket Network's decentralized RPC gateway, with no API keys or authentication.